Terminal-Bench 3, a public terminal-agent benchmark of 74 tasks, was run by Anthropic on Claude Managed Agents to measure cost. The platform's built-in tools were replaced with two custom tools: a shell and a file editor, both run by the evaluation harness inside each task's own container. Every model went through the task set twice at `high` effort.